Wen, a student building a class project with Claude Code, wants a command of her own to run whenever Claude changes a file, and she cannot tell where such a rule would be written or what pieces it needs.

The feature is a hook, a command that Claude Code runs at a specific point in its lifecycle. Hooks are configured by editing `settings.json` directly, and each one has three parts. First comes the event, such as `PostToolUse`, which runs after a tool call completes. Second is an optional matcher, which says which tools the hook applies to; `"Edit|Write"` covers the Edit and Write tools. Third is the command to run.

Wen opens `settings.json`, picks `PostToolUse`, sets the matcher to `"Edit|Write"`, and adds her command. Afterwards she can type `/hooks` inside Claude Code to check that the new hook is listed.